`appendOfflineAccess` is a boolean in the `inferenceIdpOidc` object of Claude Desktop on third-party (3P) (since version 2.7032.0), and it defaults to true. In access-token mode, where `bearerTokenType` is `access_token`, it adds `offline_access` to the scopes so that the identity provider returns a refresh token for silent refresh. Turn it off only if your authorization server rejects `offline_access` as an unknown scope. In that case, add the server's own refresh-token scope to `scopes`.